The PubMed connector for Claude can match a journal citation to its PubMed ID (PMID), which is useful for verifying references. Given a prompt like "Look up this citation: Smith J, Nature 2020, vol 52, page 811", Claude searches PubMed for the matching entry. The connector also converts between three identifier formats: the PMID, the PMC ID associated with PubMed Central, and the DOI.